Usage analytics show how much a team uses Claude Enterprise, but not what people do with it, how much they value it, or what gets in their way. Admins can ask users those questions directly inside Claude by sending an in-product survey. The path is Analytics > Surveys > New survey, open to a Primary Owner, Owner, Admin, or any custom role that has Analytics view access. One exception applies: the feature has not yet reached organizations using customer-managed encryption keys (CMEK).